# Questions and Answers About SEP-2575 ("Make MCP Stateless")

**What kind of document is SEP-2575?**
It is a Standards Track proposal for the Model Context Protocol (MCP). Its creation date is 2025-06-18 and its status is Final.

**Can I build an MCP implementation from it alone?**
No. SEP-2575 is preserved as a historical record of the design that was accepted. Anything changed in the protocol after finalization is missing from it. The authoritative requirements are in the current MCP specification and its changelog.

**Who wrote it, and which pull request does it belong to?**
The authors are Jonathan Hefner, Mark Roth, Shaun Smith, Harvey Tuch and Kurtis Van Gent. Its sponsor is Kurtis Van Gent. It corresponds to pull request #2575 in the `modelcontextprotocol/modelcontextprotocol` repository.

**What does "pay as you go" mean in this proposal?**
The phrase refers to protocol complexity and state. MCP would offer simple, stateless features by default. Stateful, long-lived connections carry overhead, and that overhead would be introduced only where the functionality is actually required.

**How did the proposal rank design options?**
It set out three principles in order of preference. Prioritizing statelessness comes first, preferring state references comes second, and treating statefulness as a last resort comes third.

**Does that ranking forbid state?**
It does not. The ordering leaves room for state references, and at the bottom for stateful logic, while placing stateless designs ahead of both.